A claims supervisor is told that his company will evaluate an AI assistant. He assumes such tools serve investment bankers and research desks, and he asks whether anyone applies them to work like his.

Claims is on the list that Anthropic gives in its guide "Claude for the financial industry." According to Anthropic, financial services organizations are using Claude for six named kinds of work:

- research
- deal work
- analysis
- claims
- model reviews
- reporting

The guide ends the list with "and more," so the six are examples and do not mark a boundary. The supervisor was right that research and deal work are included, but his own function sits beside them, as do model reviews and reporting. To see particular cases, he can turn to the customer examples from across the industry that Anthropic's guide includes.